**Holding off a push for one session only**

When you want Claude Code to hold back an action just for the current auto mode session, you can simply tell Claude, for example "don't push until I review." Matching actions that come before auto mode's classifier are then blocked. The limit depends on that message, though, and context compaction can remove it, taking the limit along. For a boundary that won't disappear this way, write it as a `permissions.ask` or `permissions.deny` rule instead.